**Cleaning the history so strict mode passes again**

After a change to a conversation with `claude-opus-5-5`, the first two thinking blocks are invalid and get dropped on each request, while the third and fourth, produced later, are kept. Delete the first two from your history and hold on to the later ones. As long as nothing else differs, the Claude API now accepts the conversation with `prefix_mismatch_behavior` set to `"error"` (beta header `thinking-binding-controls-2026-08-01`). At that point there's no further need to send `"drop_block"`.